Stripe's education program for AI coding assistants, including Claude Code, used several channels: engineering all-hands presentations, dedicated training sessions and "hint buttons" placed strategically throughout internal tools. These reinforced the lesson that assistants need context from the engineer. According to Anthropic's customer case study, local examples proved more effective than centralized training, because teams that discovered effective prompts for their specific codebases shared those patterns within their groups.